An on-call engineer at a travel booking company is writing a checklist of the ways a connection to an outside service tends to fall over, so new hires know what to watch for.

Anthropic's October 27, 2025 article "How to integrate APIs seamlessly" names three common API integration failures that belong on that list:

- Authentication tokens expire during critical workflows, triggering 401 errors that cascade through a team's services.
- Rate limits, the caps a vendor places on requests, silently throttle traffic and cause timeout failures downstream.
- Schema changes in third-party APIs, meaning changes to the shape of the data, break production integrations without warning.

The article says such failures cost teams hours. It adds that a team already parsing 429 responses and handling token refresh loops is "firefighting instead of building."